A bakery-supply ordering assistant receives price lists as .csv, delivery notes as .txt, and the occasional Excel workbook or Word letter. The developer prints every one of them to PDF before sending it to Claude, which is slow and only partly needed. On Claude Platform, `document` content blocks take plain text files such as .txt, .csv and .md directly: upload them to the Files API with MIME type `text/plain`, then reference them by `file_id`. In the Anthropic Python SDK:

```python
client = anthropic.Anthropic()
with open("/path/to/prices.csv", "rb") as f:
    file_upload = client.files.upload(file=("prices.csv", f, "text/plain"))
```

The conversion step stays for .xlsx and .docx. Binary formats like these are not supported in document blocks and must become text or PDF first. The platform must offer `file_id` sources for the upload route.